"We're on an active model, so nothing in our integration can be out of date." A developer at a freight-quote startup says this during planning, because his upkeep routine consists of comparing one model ID with Anthropic's retirement dates.

Model IDs are only part of what Anthropic deprecates. Occasionally it also deprecates a Claude API request parameter that no longer applies to current models, so the fields in the request body need reviewing too. A new model can reject such a parameter, and a new API version can remove it for every model.

His quote explainer still sends `top_p`. That parameter, along with `temperature` and `top_k`, was removed in API version `2026-10-21`, where it returns a 400 error. Earlier versions return the error for non-default values on Claude 4.7 and later models and Claude Mythos Preview. The recommended replacement is to omit it and use prompting.